# Test plan: a request builder for mixed-model Claude conversations

The unit under test is application code in Python that turns one stored history into a Messages API request for whichever model was picked. Only select Claude models accept `role: "system"` messages, so the builder branches on that:

```python
def build(stored, accepts_system, temp_system, temp_tools):
    if accepts_system:
        return {"system": stored["system"], "tools": stored["tools"],
                "messages": stored["messages"]}
    kept = [m for m in stored["messages"] if m["role"] != "system"]
    return {"system": temp_system, "tools": temp_tools, "messages": kept}
```

**Test 1: no system messages for Claude Opus 4.7.** That model rejects them with a 400 error. Assert that none are in the request and that the instructions and tool changes it needs appear in the top-level `system` and `tools`.

**Test 2: storage is untouched.** After test 1, `stored` still holds every system message, the original system prompt and the original tools.

**Test 3: the temporary edit is limited to cases known to be safe.** Models with preserved thinking run a prefix check, which fails a thinking block (earlier reasoning) when the `system`, `tools` or messages before it have changed. On the Claude API that check skips models without preserved thinking and their blocks, which is why the edit is safe for them. Flag other combinations for review.

**Test 4: a turn from another provider's model.** Assert that it lands at the end of the history as `text` and `tool_use` content. Claude's earlier thinking stays valid and is still sent.

**Test 5: thinking type.** For conversations whose requests set `"disabled"` or `"between_tools"`, assert that the destination model has been checked for the thinking types it accepts. An unaccepted type causes a 400 error.